For a museum's audio-tour editor, Claude Opus 5.6 drafts each stop as a title, a room number and a long narration. The developer wants curators to watch the draft appear and needs to know what rhythm the interface should expect.

Streamed JSON outputs on the Claude API (`output_config.format`) arrive one key and value at a time, so the title and room number each land as a unit. A long string value such as the narration usually arrives word by word after its first 200 bytes. The size of the pieces might change, so the editor shouldn't depend on a fixed chunk length.

There are exceptions. A list of strings or numbers can come all at once, as can a string with `enum`, `const`, `format`, or `pattern`, and any long string on Amazon Bedrock or Claude Models on Google Cloud (Google managed).